After a two-hour kickoff, a marketing lead has to turn the conversation into a shared plan the whole team can edit, and his next call starts in fifteen minutes.

Zoom Docs addresses that step. Anthropic's case study on Zoom says Claude helps transform meeting content into actionable collaborative documents, wikis and plans within Zoom Docs. The stated purpose is to streamline post-meeting follow-ups and documentation, a process that is often time-consuming. The case study ties this to a specific complaint: people lack enough time between meetings to complete tasks. Zoom Docs is listed among the ways Zoom AI Companion, the company's AI assistant, helps with hybrid work, and AI Companion runs on Claude alongside other third-party models.